**Q: I'm new to Claude Tag. Our admin connected an AWS role, and I'd like to use it privately by DMing `@Claude`. Will that work?**

It won't. Claude Tag has personal sessions and agent sessions. A direct message with `@Claude` is a personal session, which runs under a person's own account. A Slack channel gives you an agent session, and the agent is Claude's identity in that channel. Federated connections, including an AWS role connection, work only in agent sessions; for an AWS role, the identity token names your organization and the agent making the request. From a DM, Claude reports HTTP 403 with a reason starting `request blocked: federated connections work only in agent sessions`. Ask in a Slack channel where the role's access bundle applies.